**Q: Our homegrown token service has no `.well-known` endpoint at all, only a public JSON file of keys. I was told the issuer URL must be reachable by Anthropic. True?**

Not in `explicit_url` mode. Register the Workload Identity Federation (WIF) issuer with this `jwks` value:

```json
{ "type": "explicit_url", "url": "https://..." }
```

Anthropic then fetches the JWKS, your set of public signing keys, straight from `url`. The `issuer_url` serves only as a string to compare with the JWT's `iss` claim, and Anthropic never connects to it. This mode suits an identity provider that serves no discovery document, and also one whose discovery document is internal-only while the JWKS is publicly reachable. Make sure the JWKS endpoint is reachable on port 443.